**`ip-renewal-watcher`**

`ip-renewal-watcher` is an agent described in the closing note of the cold-start-interview skill, part of the ip-legal plugin in Anthropic's claude-for-legal repository. According to that note, the agent watches the portfolio register, the YAML file (`portfolio.yaml`) that holds the user's IP registrations, and flags upcoming renewal deadlines against the user's cadence. The note also says how to read a failure: if a deadline goes unflagged, the user should treat the missed flag as a gap in the register and close it.